A developer who wants everything in their Raindrop org reachable from inside a coding assistant can get it through one MCP server, according to the company that makes it. That server is offered on the Claude marketplace at claude.com/marketplace/plugins/raindrop-ai, where the entry is named Raindrop and summed up in three words: "Monitor your Agent".